`modelPrefer1mContext` is a key for the `desktop` block of a Claude apps gateway policy in `gateway.yaml`. Setting it to `true` makes Claude Desktop's model picker show only the 1M context option, which is a model's `[1m]` variant. Members' machines need Claude Desktop 2.31226.0 or later. This example sets it on the catch-all policy:

```yaml
managed:
  policies:
    - match: {}
      desktop:
        modelPrefer1mContext: true
```